# Worked example: counting threads against the 25-thread cap

A Claude Managed Agents session (beta) has been running for some time, and its coordinator agent has delegated often. A developer lists the threads with the Python SDK, which calls `GET /v1/sessions/{sid}/threads`:

```python
for t in client.beta.sessions.threads.list(session_id):
    print(t.id, t.status, t.parent_thread_id, t.workflow_run_id, t.archived_at)
```

Each item is a `SessionThread`, which also has `agent` and optional `stats` and `usage`. Its `status` is one of `running`, `idle`, `rescheduling` and `terminated`. Suppose 67 threads come back, none of them archived.

- One has a null `parent_thread_id`. It is the primary thread, not a child.
- Forty have a non-null `workflow_run_id`, so they belong to a dynamic workflow run and are exempt from the cap.
- One has `agent` equal to `{"type": "advisor", "model": ...}`. Advisor threads are exempt too.
- Twenty-five remain, 20 of them `idle`.

The session is at its maximum of 25 child threads, because idle threads count until archived. Archiving one that is no longer needed removes it from the count:

```python
t = client.beta.sessions.threads.retrieve(thread_id, session_id=session_id)  # GET .../threads/{tid}
client.beta.sessions.threads.archive(thread_id, session_id=session_id)       # POST .../threads/{tid}/archive
```

Identifying threads by `agent.id` works only for some. The usual resolved snapshot has `id`, `name`, `model`, `system`, `tools`, `skills`, `mcp_servers` and `version`. Agents defined by a workflow or by the coordinator use the `inline` form: the session agent's config with no `id`, `version` or `multiagent`, and a `name`, `description` and `system` of their own.

The developer also notices that the threads' `usage.list_cost` values do not add up to the session's. That is expected, since the session amount includes running time and every amount is rounded separately. The session-level `usage.list_cost` is the one to trust.